Before rolling out Claude Code cloud sessions, an IT administrator named Rahul wants to know whether his engineers can let Claude call outside services without putting keys inside the session's VM.

The feature is network secrets: API keys stored on a cloud environment and added to requests by Anthropic's agent proxy. They come with Pro, Max, Ultra, Team, and Enterprise plans. Beyond the plan, Rahul has three conditions to check. The environment must be Anthropic-hosted, since self-hosted environments have no network secrets. The API has to accept connections from the internet, because requests leave from Anthropic's network. Finally, an organization that uses customer-managed encryption keys can't save network secrets at all. On Team and Enterprise, role limits also apply to people with the Admin or User role.